About 5-6% is the historical average equity risk premium; multiplied by beta and added to the 10-year Treasury yield, it gives cost of equity under CAPM. Beta is found by regressing stock returns on the market or borrowed from a comparable. On the debt side, the risk-free rate plus a credit spread reflects the current borrowing rate or what bonds imply, with a credit-rating adjustment when the company has no bonds outstanding. Both are WACC (weighted average cost of capital) inputs in `valuation-methodologies.md`, from the initiating-coverage skill in Anthropic's financial-services repository.